The Development Partner Program is Anthropic's optional program in which eligible organizations share their Claude Code sessions to help improve Claude. For an organization on invoice billing, eligibility is checked through its Anthropic account executive, whom the organization contacts to see whether it qualifies. Accounts on Anthropic's zero data retention agreement are not eligible for the program.